**Testing delivery and timing of the Zoom RTMS start webhook**

To test webhook delivery for a Zoom Real-Time Media Streams (RTMS) bot, send a POST request to its endpoint:

```bash
curl -X POST YOUR_WEBHOOK_URL
```

Timing can also be the cause: if the meeting begins later than expected, the setting to raise is `webhook_wait_timeout_ms`. RTMS may also never have started at all, which the Zoom client or the REST API response will show. All three measures are recommended by the RTMS Bot guide in the partner-built Zoom plugin for the case where `waitForRTMSWebhook()`, its wait for the `meeting.rtms_started` event, times out.